**Do I have to wait for new sessions before a repo change applies?**

*I know that running Claude Tag sessions keep their original Bundle instructions, so I figured repositories work the same way.*

They behave differently. Instructions stay as they were when a session started, but a change made with Update Bundle Repositories in the Claude Tag API (beta, Claude Enterprise organizations only) does reach running sessions. It doesn't reach them immediately, so expect a delay after the request succeeds. Removal also has a limit: a running session keeps whatever it already copied from a repository that you took out of the Bundle's write access or read-only list.